`provider_not_allowed` is an error code of the Claude API's beta External Storage endpoints, returned with HTTP status 400. External Storage is a bucket in the organization's own cloud account, registered through `/v1/organizations/external_storage`. This code means the request can't use External Storage on this cloud provider, and the error's message says why. The details object is `BetaProviderNotAllowedErrorDetails`:

```json
{"error_code": "provider_not_allowed"}
```